# Claude for Law School Clinics: Purpose and Design

Claude for Law School Clinics is the `legal-clinic` plugin in Anthropic's GitHub repository anthropics/claude-for-legal. It is built for law school clinics, the institutions where law students, supervised by clinical professors, provide free legal services to people who can't afford representation. The plugin's README names immigration, housing, family law, consumer protection, criminal defense and civil rights as areas of clinic work.

The README describes clinics as structurally capacity-constrained. One supervising professor manages 5–10 students. Each student carries a handful of cases alongside classes, and the students turn over every semester. Administrative tasks such as intake write-ups, first drafts, research starting points and status updates take up hours that could go to advising clients. According to the README, the results are long waitlists, limited caseloads and people who give up waiting.

The plugin's stated design principle answers this constraint: "It accelerates the non-educational parts. It preserves the analytical work." The README's claim is that cutting the time cost of everything around the lawyering lets the same professor and students serve more clients, while students spend more of their time on analysis and strategy.

Two roles use the plugin. The supervising professor runs `/cold-start-interview` once to configure the clinic context, and runs `/supervisor-review-queue` if formal review is enabled. Students begin the semester with `/ramp` and then work with `/client-intake`, `/draft`, `/memo`, `/research-start`, `/status` and `/client-letter`. What students receive from these commands is a set of starting points, never final work product.